**Troubleshooting a Tear Sheet: Symptoms and the Rules That Prevent Them**

The S&P Global plugin's tear-sheet skill, found in anthropics/financial-services, has Claude generate a Word document from a Node.js script. All of the skill's docx-js component functions and constants are to be copied into that script. Several visible faults are tied to a specific rule.

**Tables have black backgrounds.** The component functions prevent this by applying `ShadingType.CLEAR` everywhere.

**A separate rule paragraph sits under a section title.** Every title should come from `createSectionHeader(...)`, which sets `border.bottom` on the title paragraph itself. Setting paragraph borders manually is not allowed.

**The header's key-value table shows borders.** The banner and its table should be produced by `createHeaderBanner(...)` rather than by hand, which enforces `borders: none`.

**The footer is missing.** The fix is to pass `createFooter(date)` to the `footers.default` property of the Document constructor.

**Bullets are inconsistent.** The `createBulletList` function uses the `•` character only and offers two styles, which differ in indent:

```javascript
  const indent =
    style === "synthesis"
      ? { left: 360, hanging: 180 }   // 360 DXA left, hanging indent for bullet
      : { left: 180 };                 // 180 DXA, no hanging
```

The `"synthesis"` style serves earnings highlights, strategic fit, integration considerations and conversation starters, while `"informational"` serves relationship entries.

**The first displayed year shows "N/A" for revenue growth.** This fault lies in retrieval rather than formatting. The skill requires 4 fiscal years of financial data for a 3-year display, because the earliest year supplies the base for the first year-over-year figure, and an "N/A" there looks like missing data.